`onSharingSourceNotification` is the `ICustomizedShareRenderEvent` callback that tells a Zoom Windows Meeting SDK app in Custom UI mode that the share source changed or that sharing closed. The partner-built Zoom plugin's guide gives two cases for handling it. If it fires with a new ID, the app should call `SetShareSourceID(nShareSourceID)` and `Show()`. If sharing has stopped, `nShareSourceID` is 0 and the app should call `Hide()`.

```cpp
void onSharingSourceNotification(unsigned int nShareSourceID) override;
```